# Who fixes it? Routing Plugins API rejections to the right person

A platform team at a Claude Enterprise organization receives failure reports from scripts that call the Plugins API. Sorting them by owner is faster than sorting them by status.

**To whoever manages keys**
- `401`: no `x-api-key` header was sent, or the key is unknown.
- `403`, when the key is missing the scope that the endpoint requires.

**To the script's author**
- `400` for invalid input, for an operation that does not apply to that plugin or marketplace, or for a query parameter that the endpoint does not recognize.
- `400` on a request that does not send the `ce-plugins-2026-09-01` beta and has a missing or invalid `anthropic-version` header, an unrecognized beta, a beta the organization cannot access, or two conflicting betas.
- `403` for uploading to, changing the served version of, or setting the default for a member's plugin or personal marketplace. The target is the problem here. Deleting a member's plugin is allowed.

**To the organization's administrators**
- `404` on every endpoint. The status normally means a missing resource, but an organization without the API enabled also gets it.
- `400` with `this endpoint is not supported for this organization type`, meaning the organization is not Claude Enterprise.

**What each report should include.** Attach the whole error body, which has the standard Claude API shape. If a status has several causes that call for different handling, the body identifies the cause and any plugin or version involved (`plugin_id` or `plugin_version_id`) under `error.details`:

```json
"details": {
  "error_code": "plugin_name_taken",
  "plugin_id": "plugin_01Hq3vX8kZcN2mB7pR4tY9wL"
}
```

That example sits inside an `invalid_request_error`. When a case goes to support, quote the body's top-level `request_id`.